**Telling Claude how a wait ended**

A wait in async tools on the Claude Messages API ends in one of three states, and Anthropic suggests a sentence for each. When the message includes a late result, whether running or final, write `A result arrived.` Without one, write `No news. The wait ended after {seconds} seconds.` if a call remains running, or `No call is running.` otherwise. Count whole seconds held, using `0` for an unheld call. The API doesn't validate this text, which goes in the `content` of the `wait` answer.

```json
{ "type": "tool_result", "tool_use_id": "toolu_02", "content": "No news. The wait ended after 120 seconds." }
```